**Tuesday's Activity Feed export is about the same size as Monday's. Good enough to call it complete?**

A similar count proves nothing, because activity volume is not a completeness check for the Compliance API Activity Feed. Types such as `claude_chat_viewed` follow each app's loading pattern, so a period with chat messages can have none of them without any data being lost.

Two mechanisms do the job. The first is the traversal: when paginated correctly, continuing while `has_more` is `true`, it returns every activity at least once. The second is the overlap or reconciliation pass that goes with window polling, where you query periods bounded by `created_at.gte` and `created_at.lt`. Repeated activities can be deduplicated on their `id` field.